**Retiring a tag without changing any project**

When a team is dissolved, its value may no longer be wanted on a project tag key's list, yet the projects tagged with it can stay as they are. Archiving does this: every project keeps the tag, and the Claude Admin API's beta project tag endpoints still return it. The same holds when a whole tag key is archived. An organization owner archives, or later restores, the key or the value in claude.ai, at https://claude.ai/admin-settings/tags.